`POST /v1/organizations/service_accounts` is the Create Service Account endpoint of the Claude API. A request to it adds a service account, a named non-human workload identity, to the organization of the caller. The full URL is `https://api.anthropic.com/v1/organizations/service_accounts`. The JSON body must include a `name`, and a successful call returns the new `ServiceAccount` object. Only an OAuth access token with the `org:admin` scope is accepted; an Admin API key does not work.